**HIPAA-ready organization for PHI and Covered Models**

A HIPAA-ready organization, separate from the existing one, is the route for processing protected health information (PHI) with a Claude model that requires 30-day data retention. Those models are the Covered Models: Claude Opus 5.6 and versions 5, 5.1 and 5.2 of Claude Fable and Claude Mythos. Raise the request with Anthropic support (https://support.claude.com) or the account team. No PHI should be sent before they confirm that the organization is ready.